Replacing the secret token of an Anthropic MCP tunnel takes effect at once: the previous token stops being valid immediately. A Docker Compose deployment built with the mcp-tunnels plugin then needs the new value written to `TUNNEL_TOKEN` in its `.env` file, followed by `docker compose up -d cloudflared` for the tunnel agent. The Claude Console control that starts this process is named **Rotate token**.